**Code review: a `betaTool()` sum tool in TypeScript**

This pull request adds a tool for the tool runner, the beta helper in the Anthropic TypeScript SDK that executes tools automatically when Claude calls them.

```typescript
import { betaTool } from "@anthropic-ai/sdk/helpers/beta/json-schema";

const calculateSumTool = betaTool({
  name: "calculate_sum",
  description: "Add two numbers together",
  inputSchema: {
    type: "object",
    properties: {
      a: { type: "number", description: "First number" },
      b: { type: "number", description: "Second number" }
    },
    required: ["a", "b"]
  },
  run: async (input) => {
    return input.a + input.b;
  }
});
```

**The definition is fine.** `betaTool()` is the helper for type-safe tools without Zod. The import path is correct, and the object has the four expected fields: `name`, `description`, a JSON Schema `inputSchema`, and `run`.

**The return value needs a change.** `run` hands back a raw number. Tool runner tools return a string or content blocks (text, image or document), depending on the SDK's tool signature, and a string is turned into one text content block. Numbers and JSON objects have to be encoded as strings first. Use `String(...)` here, and `JSON.stringify(...)` for an object.

**The schema is not enforced at runtime.** Declaring `a` and `b` as required numbers does not cause `betaTool()` to check the values Claude generates. If the tool depends on those types, test them within `run`.

Suggested replacement:

```typescript
run: async (input) => {
  if (typeof input.a !== "number" || typeof input.b !== "number") {
    return "Both a and b must be numbers.";
  }
  return String(input.a + input.b);
}
```